Rafael built a scheduling connector for a regional theater group and put it behind an MCP tunnel. His authorization server lets clients sign themselves up on the fly, and he assumed Claude would do so when the administrator turned on automatic connections for staff.

Those automatic connections come from Enterprise Managed Auth, which Claude calls auto-connect and offers on Team and Enterprise plans. Claude exchanges a signed identity assertion for an access token, with no consent screen. Dynamic Client Registration, the on-the-fly method Rafael relied on, isn't supported.

For a tunneled server he registers a client for Claude in one of two ways:

1. Accept Claude's Client ID Metadata Document. The document's URL then serves as the `client_id`, and the authorization server needs outbound HTTPS to `claude.ai`.
2. Create a client himself and give it to the administrator, who enters it as **Your own OAuth client**.